The response deadline for a Safety Case falls 7 calendar days after the case's `created_at` timestamp. A Safety Case is a set of flagged messages that Anthropic sends an organization to investigate, and the beta Safety Cases API lets the organization's tools answer it. The answer is a single request stating what the investigation found. The count is in calendar days rather than business days. Sending the request closes the case, and the submitted response can't be altered afterward.